**`user_message_uuid` on stream events**

`user_message_uuid` is a field that Claude Code sets on certain stream events when the Claude Agent SDK streams partial messages. It appears on the first stream event of a turn that isn't a ping, and it is set again when the message that the turn is answering changes. Claude Code sets it only under certain conditions, so it is not guaranteed. The Python `StreamEvent` type doesn't expose `user_message_uuid`.